An engineer maintains a regression tester that clicks through a web shop's checkout. It runs on Claude Mythos 5 through the Claude API, and she plans to move it to Amazon Bedrock (bedrock-runtime) with the model choice unchanged.

The tester relies on the browser use tool (`browser_toolset_20260801`), which lets Claude read and act on webpages in a browser her application runs. Model support for this tool differs by platform. Claude Mythos 5 is supported on the Claude API, but it is missing from the tool's model list for Amazon Bedrock (bedrock-runtime). Two other Mythos versions are on that list: Claude Mythos 5.2 and Claude Mythos 5.1, both through the Messages API.

To stay in the Mythos family after the move, she switches the request's model to Claude Mythos 5.2 or Claude Mythos 5.1 and keeps the same toolset entry in `tools`.